To find out whether saved instructions work by themselves, keep the conversation that produced them out of Claude's view. Open a new, empty chat. Before the first message goes out, switch memory off for that one chat if it is currently on. A prompt like "Describe a dog." then shows whether Claude applies a saved rule for dog descriptions. These steps are the way to test a newly created skill, the folder of written instructions that Claude opens when a job calls for it.